Sofia, an engineering manager, used to condense her team's database debates herself. Her notes followed the argument turn by turn, with who proposed what and who objected, and readers had to reach the last paragraph to learn the result.

When she hands this job to Claude Cowork, two words in the prompt shape the result. Asking for what was "actually decided" is asking Claude to skip the deliberation and give the outcome, the owners and the open questions without the back-and-forth. The suggested prompt for a decision log entry opens that way: "Tell me what was actually decided, who owns each next step with the date they committed to, and what's still open or contested." Sofia uses that wording so that the entry in her team's log records the choice and leaves out the debate behind it.